**Why a Claude Code alias can give an older or unavailable model**

Users on a third-party provider such as Amazon Bedrock may find that `opus` is behind the latest Anthropic release, or that it refers to a model their account hasn't enabled yet. This can happen when no model version has been pinned. In that case Claude Code maps `opus`, like `fable`, `sonnet` and `haiku`, to the built-in default model ID it holds for that provider.